**Lecture notes: splitting an agent platform into hostable halves**

An autonomous agent needs a place to think and a place to act. Claude Managed Agents, which runs Claude as such an agent, follows a short cycle: you define an agent, you start a session, and you trade events with the agent while it carries out its work. Four concepts underlie the product: agents, environments, sessions, and events.

Behind that cycle sit two parts that a customer may host.

The *service* consists of the API, the agent loop, and the storage that holds agents, sessions, and session history. The *sandboxes* are the isolated workspaces in which an agent's tools execute commands and handle files. A sandbox can be a container, a VM, or another isolated workspace.

With cloud sandboxes, the default, Anthropic has the sandboxes, the service, and the model. The other two options are named after what moves to you:

- **Self-hosted sandboxes:** the sandboxes are yours, while Anthropic keeps the service and the model.
- **Self-hosted Managed Agents:** the sandboxes and the service are both yours, and the model runs at Anthropic or at a provider that you choose.

The second option extends the first, and two needs justify it. One is that you must store agents, sessions, and session history yourself. The other is that model calls must go to an inference provider of your choice. A team whose only need is to have tools run on its own infrastructure should use self-hosted sandboxes and leave the service with Anthropic.